**Arch Linux versus other distributions for Eclipse JDT.LS**

Arch Linux users can install the Java language server Eclipse JDT.LS from the AUR (Arch User Repository) with this command:

```bash
yay -S jdtls
```

People on other Linux distributions are not given a package manager command and are told that manual installation is required. Both instructions come from the README of jdtls-lsp, the plugin that provides Eclipse JDT.LS for Claude Code.